A data analyst named Oluwaseun finished an experiment with an agent on Amazon Bedrock and wants a single command he can paste into a terminal to get rid of the session, without writing a program.

The beta Delete Session (Amazon Bedrock) endpoint of the Claude API permanently deletes a Managed Agents session, and one curl call is enough. He sets `AWS_REGION`, `SESSION_ID`, `AWS_ACCESS_KEY_ID`, `AWS_SECRET_ACCESS_KEY` and `AWS_SESSION_TOKEN`, then runs:

```bash
curl https://bedrock.$AWS_REGION.amazonaws.com/anthropic/v1/sessions/$SESSION_ID \
    -X DELETE \
    -H 'anthropic-version: 2026-10-21' \
    -H 'anthropic-beta: managed-agents-2026-04-01' \
    --aws-sigv4 "aws:amz:$AWS_REGION:bedrock" \
    --user "$AWS_ACCESS_KEY_ID:$AWS_SECRET_ACCESS_KEY" \
    -H "x-amz-security-token: $AWS_SESSION_TOKEN"
```

The command combines the regional URL, the `DELETE` method, the two optional Anthropic headers and AWS SigV4 signing. A successful call returns status 200 with `type` set to `"session_deleted"`.